brand-newsletter is an item in the Beehiiv plugin, which is listed in the Claude marketplace. It sets three things on beehiiv: the post theme, the post template theme and the footer. The aim is to make them match the publication's brand colours and style. It can work from any of three inputs: a site URL, a logo or colours that the user provides.